**How a session thread's cost is represented**

A Managed Agents session thread's cost at public list rates (Claude API beta) is returned as two values instead of a bare number. In the Archive Session Thread example response, the amount is the quoted string `"2500"` and the currency is `"USD"`, giving `{"amount": "2500", "currency": "USD"}`. The session-level figure, not the thread's, is authoritative and is what a budget is enforced against; a budget's amount is in cents, so `"500"` is $5. Once cost tracking is available for the thread, the object appears as `usage.list_cost`.